There is a hands-off route and a manual route for getting Anthropic's Claude API reference skill into Claude Code as a plugin. The hands-off route is a request: `Install the claude-api plugin from the anthropics/skills plugin marketplace`. The manual route begins with `/plugin marketplace add anthropics/skills` and continues with `/plugin install claude-api@anthropic-agent-skills`. Each one installs the `claude-api` Agent Skill.